**Generative AI: current limitations**

Generative AI, the type of AI that creates new content, has current limitations that Claude Academy's AI Fluency for K-12 Educators course names in four parts:

- **Knowledge cutoff dates**, which can leave information about recent events stale.
- **Potential for hallucinations**, such as recommending a resource that does not exist.
- **Context window constraints**, meaning limits on how much material it can work with at once.
- **Challenges with complex reasoning.**

The list appears in the lesson "AI capabilities and limitations."